# Why a Long-Running Agent Needs Compaction

An agent built on the Claude API accumulates tool results, reasoning and messages with every turn. If nothing manages that growth, the run heads toward one of two failures. The first is the context-window limit, which is a hard stop on smaller windows. The second is context rot, the decline in accurate recall as the number of tokens in the window rises. Rot can meaningfully degrade an agent's work before any limit is reached.

Compaction addresses both failures. The Claude API provides it as the `compact_20260112` context edit, enabled with the beta `compact-2026-01-12`. The developer sets a trigger, a token threshold with a minimum of 50K. Once the context crosses that threshold, a model-generated summary replaces the older conversation and the context size drops sharply. The agent carries on with its task in a lean window instead of an ever-growing one.

A large context window does not remove the problem. An agent without compaction can finish its task when the window is big enough to hold everything, but each turn pays to process the full accumulated pile. The same run on a smaller window would be cut off mid-task.

The Claude Cookbook context engineering tutorial of March 20, 2026 measured this with a research agent that read eight review files on model organisms for aging research.

| Run | Configuration | Peak context | Compaction events |
|---|---|---|---|
| Baseline | No context management | 335,279 tokens | None |
| Compaction | `compact_20260112`, 180,000-token trigger | 169,164 tokens | 1 |

Both runs completed the task. The baseline did so only because its window could hold 335,279 tokens, while the compacted run peaked at roughly half that size.